**What do I have to say for the scientific-problem-selection skill to be relevant?**

The skill's description, in the bio-research plugin of Anthropic's anthropics/knowledge-work-plugins repository, lists six situations in which it should be used: a user asks to pitch a new research idea, work through a project problem, evaluate project risks, plan research strategy, navigate decision trees, or get help choosing what scientific problem to work on. It also gives five typical requests as examples: "I have an idea for a project", "I'm stuck on my research", "help me evaluate this project", "what should I work on" and "I need strategic advice about my research".